**`statusCode()` and `status` for a Claude API 402**

`statusCode()` on Java's `AnthropicServiceException` returns the HTTP status, as `status` does on PHP's `APIStatusException` and Ruby's `APIStatusError`. They matter for 402 (`billing_error`, a billing or payment information issue), because none of these three Claude API SDKs defines a class for that status. Catch the general class, then compare:

```java
try {
    // Claude API call
} catch (AnthropicServiceException e) {
    if (e.statusCode() == 402) {
        // billing or payment issue
    }
}
```